# Worked example: a discovery run with a gap and a conflict

This hypothetical run follows the rules of the discover-brand skill in Brand Voice, Tribe AI's plugin for Claude Cowork. The skill coordinates an agent that searches connected platforms for brand materials and returns a discovery report.

A marketing lead has Notion, Google Drive and Confluence connected and starts discovery:

```
/brand-voice:discover-brand
```

**The gap.** Confluence is connected but returns permission errors. For this case the skill's instruction is to note the gap and continue with the other platforms, so the search proceeds on Notion and Google Drive.

**The ambiguity.** The agent finds a 2023 style guide and a 2024 brand update that conflict, and it finds no social media guidelines. Both become open questions, the skill's term for ambiguity that the agent cannot resolve. They match two of the three types it lists, conflicting documents and missing critical sections. The third type, inconsistent terminology across platforms, does not come up in this run.

**The presentation.** Each of the two questions carries an agent recommendation, as every open question does under the skill. Claude is told to frame them as "confirm or override", not as dead ends, so the lead can accept or replace each recommendation.

**The follow-up.** Two of the offered next steps fit here. "Save report" stores the discovery report to Notion or as a local file. "Expand search" looks at additional platforms or searches deeper, and is meant for low coverage.